Skills are saved instructions that let Claude repeat a workflow the way the user does it, whenever that work comes up. In the Claude desktop app, a skill can be recorded instead of written. Start the recording from the plus menu in the message box, do the task once while saying what you're doing, choose Done, then review the skill Claude proposes and save it. The skill is then available in Claude. While recording, don't type passwords or secrets, and don't show sensitive information or private conversations.